While a lab's simulation tool is still computing, its developer sees a result for that same call appear on the research agent's stream. He wonders whether two results will follow, and whether he can tell from the call ID which one came from his code.

In Claude Managed Agents (beta, header `managed-agents-2026-04-01`), a session with async tools lets the agent work while calls run, and the server or one of the agent's scripts can also write a `user.custom_tool_result` event. A call has at most one result event on the stream of the thread that made the call, so a second won't appear there.

Timing gives a partial answer about authorship. A custom tool call's result that appears before the client sends its own isn't the client's. One that appears afterward is ambiguous, because the call ID doesn't show who wrote it. His code shouldn't take a matching ID as proof of authorship.